Mei's engineers are forced to sign in to Claude Code again whenever their session lifetime runs out, and her workaround has been to lengthen that lifetime. The Claude apps gateway log shows refreshes failing at `userinfo_no_id_token`, meaning her Okta tenant returned no id_token on refresh.

Setting `oidc.scope_on_refresh: true`, available in gateway v2.1.260 or later, makes the refresh request ask for `openid` again. Some identity providers, Okta among them, return an id_token on refresh only when asked.

The key has no effect on PingFederate. There, an administrator enables **Return ID Token On Refresh Grant** under **Applications > OAuth > OpenID Connect Policy Management**. For other providers that still omit the id_token, check whether the userinfo endpoint accepts access tokens issued by a refresh.

Mei's workaround, raising `session.ttl_hours`, is only a stopgap and carries a deprovisioning tradeoff.